**Get-ChildItem filters and Windows PowerShell 5.1 in Claude Code**

*I've always assumed `-Include` and `-Exclude` work with any `Get-ChildItem` call. So why is Claude Code showing `Windows PowerShell 5.1 ignores -Include and -Exclude in Get-ChildItem -LiteralPath`?*

That assumption fails for this particular combination. As the message states, Windows PowerShell 5.1 disregards those two parameters when `Get-ChildItem` is used with `-LiteralPath`, so they wouldn't filter anything. The fix is to ask Claude to filter with `Where-Object` instead:

```text
Drop -Include and -Exclude from that Get-ChildItem -LiteralPath command and filter with Where-Object instead.
```

The message names version 5.1 of Windows PowerShell and the `-LiteralPath` form specifically.